**Alerting on EFS Safety Cases for a Bedrock platform**

*We'd like on-call to hear about it when a Safety Case lands. The Claude Platform pages describe alerts for that. Do those work for our Amazon Bedrock setup?*

Use S3 event notifications instead. For a platform offering Enterprise Frontier Safeguards (EFS) on Amazon Bedrock, they replace the new-Case alerts described for Claude Platform. A Safety Case on Bedrock comes only as a file, which appears in the bucket under `review-cases/` when automated review finds possible misuse. Prompt notice matters, since a response is due within 7 calendar days of the Case's arrival. If an end customer's Cases go unanswered and Anthropic can't reach you, that customer might lose access to the models that EFS covers.